# Reading note: the research-based items in Claude Academy's AI Fluency collection

AI Fluency is the Claude Academy collection devoted to AI's strengths, the places where it breaks down, and effective ways of working with it. Several of its items present or build on Anthropic's education research.

One of them concerns discernment. "Anthropic Education Report: How people check Claude's work" rests on answers from 129 Claude Academy participants, who were asked what discernment looks like in their work with Claude. Three findings came out of it:

- Verification against something external is the usual meaning of checking Claude's work.
- The largest obstacle is a lack of domain expertise.
- New discernment habits are prompted by errors that were caught too late.

A second item turns research into a lookup tool. The tutorial "The 4 Ds of AI Fluency — Behavioral Indicators" collects every AI fluency behavior cited in the Anthropic Education Report. A reader can use it as a quick reference to see what a given behavior looks like and to find specific tactics for daily work.

The remaining three are tutorials listed for those who teach and facilitate. "Anthropic Education Report: The AI Fluency Index" takes 10 minutes. "A discussion guide for the AI Fluency Index" also takes 10 minutes. The shortest, at 6 minutes, is "Getting good at Claude: A research-backed curriculum".

Two titles begin with "Anthropic Education Report", so the subtitle matters when searching. "How people check Claude's work" is the one with the 129 participants and the findings on discernment, while "The AI Fluency Index" is the 10-minute tutorial that has a discussion guide listed beside it.